**A connection is not proof of billability**

A connection in Linked billing (Claude Platform OAuth, beta) joins a customer's Claude organization to one of the operator's user profiles. A successful code exchange, in which the back end trades the authorization code for the connection ID and OAuth tokens, shows that this connection exists. It doesn't show that Anthropic can bill the organization, which can link earlier than that, for example before it has billing set up. The product's confirmation should say that the customer is linked and avoid saying that billing is active.